**`us.anthropic.claude-haiku-4-5-20251001-v1:0`**

`us.anthropic.claude-haiku-4-5-20251001-v1:0` is the Amazon Bedrock inference profile ID for Claude Haiku 4.5. An inference profile routes requests to an AWS region that hosts the model. The Claude Academy course on Claude with Amazon Bedrock uses Claude Haiku 4.5 in its examples, storing this ID in a Python variable named `model_id` and passing it as `modelId` to the boto3 `converse` method:

```python
import boto3

client = boto3.client("bedrock-runtime", region_name="us-west-2")
model_id = "us.anthropic.claude-haiku-4-5-20251001-v1:0"
user_message = {"role": "user", "content": [{"text": "What's 1+1?"}]}

response = client.converse(modelId=model_id, messages=[user_message])
```